A veterinary clinic group is dropping an old scheduling vendor at `api.example.com`. Its developer forbids the host for the Slack workspace and is about to close the ticket.

The work isn't finished. In Claude Tag (API in beta, Claude Enterprise organizations only), a block entry in a workspace's Bundle doesn't hold everywhere. In an Anthropic-hosted environment, Bundles attached to a channel are checked before the workspace's, so one of them can still allow the host. Finding every opening means reviewing four things:

1. Allow entries in every Bundle, including the wildcards `*` and `*.example.com`. `GET /domains` lists a Bundle's entries.
2. Every Bundle's credentials, since a matching credential also lets a request through.
3. Each channel's own Bundle, opened in claude.ai, because the API can't read it.
4. Each channel's environment, which governs some requests that domain entries don't cover.